**Q: I thought MCP tasks were a niche side feature that a client had to request. Why can servers now hand one back unprompted?**

SEP-2663, the MCP Tasks Extension proposal created 2026-04-27, allows unsolicited tasks in addition to immediate results. The client declares support for the extension, and the server decides per request whether to create a task. This promotes tasks to a first-class concept intended for all persistent operations, rather than a parallel and somewhat specialized one.

The stated reasons were MCP's move away from stateful protocol interactions, the experimental state of tasks at the time, and a wish to reduce the overall specification's complexity while making tasks more native to MCP. The SEP is Final and kept as a historical record.